Two kinds of caller can reach a tool in the Claude API: the model, through a `tool_use` block that it writes directly, and code that runs inside a code execution sandbox of version `code_execution_20260120` or later. The first is named `"direct"` and the second `"code_execution_20260120"`. Either one or both can go in the tool's `allowed_callers` array, on tools that support those values. A definition with no `allowed_callers` property behaves the same as this one:

```json
"allowed_callers": ["direct"]
```